Independent bookshops subscribe to one inventory assistant, each uploading supplier catalogs and discount terms. The vendor's current scheme prefixes filenames with a shop code and keeps everything together.

For a multitenant application on the Files API, the recommended design is a separate workspace for each tenant. The workspace is the isolation boundary for files, so one per bookshop gives each shop's data hard isolation from every other's. A filename prefix cannot do that, because any API key with access to a workspace can reach all files in it.

An organization can have up to 1,000 workspaces by default, and the account team handles requests for more. On Claude Platform on AWS and Claude Models on Google Cloud (Anthropic managed), the cloud provider's IAM, its access-control system, governs access to workspaces. A vendor on either platform reviews those access rules before trusting workspaces to separate shops.